A database administrator at an insurer gets a ticket: the investigations unit needs claims loaded from her team's SQL Server instance. She wants to know what access is needed and what the first query will be.

The LOAD-CLAIMS guide of the fraud-detection skill in anthropics/healthcare handles Postgres, Snowflake, SQL Server, BigQuery and Oracle the same way. Claude asks for a read-only connection string, or for `psql` or `sqlcmd` credentials. It then samples the data with DuckDB, attaching the source, describing it and pulling 100 rows:

```
duckdb -c "ATTACH '<conn>' AS src; DESCRIBE; SELECT * FROM src.<t> LIMIT 100"
```

Here `<conn>` is the connection string and `<t>` is the table. The guide notes that DuckDB has native scanners for most of these databases. A sample of about 100 rows gives Claude the column names it needs to propose a mapping.